What the Claude Console labels an environment key is an environment access token, and the Compliance API's activity names use the word "token". Generating a key shows up in `GET /v1/compliance/activities` as `environment_token_minted`, and revoking one shows up as `environment_token_revoked`. For the environments themselves, creation is `environment_created`, an update is `environment_updated`, archiving is `environment_archived`, and deletion is `environment_deleted`.